A secret written into the text of a Claude Code deny rule can end up in one of Claude's replies. The cause is a behavior of auto mode, the mode in which a classifier reviews tool calls in place of routine permission prompts: Claude is able to read the deny rules in your settings, which lets it steer away from blocked actions, and it may repeat a rule's wording when it answers. Leave secrets out when you write those rules.